An undergraduate preparing for the Putnam is reading about an automated solver's second-attempt stage and wants to know what that stage may do that the first attempt could not.

In the math-olympiad skill, from the anthropics/claude-plugins-official repository, this stage is deep mode. It is one focused agent working with unlimited time and no wall-clock pressure. Unlike the reasoning-only solvers of the standard workflow, it may run targeted computation: modular arithmetic checks, enumeration of small cases, and symbolic verification of identities. Exploratory brute force and unbounded recursion are ruled out.

The agent begins from the reason the earlier attempt abstained. If the verifiers (agents that attack a proof looking for holes) found a specific gap, it starts at that gap. If the solvers never claimed a complete proof, it starts from whatever they partially proved.